The `/buyer-list` command of the Investment Banking plugin (in Anthropic's GitHub repository anthropics/financial-services) relies on a skill with the same name. Its first instruction tells Claude to load the `buyer-list` skill and then assemble a universe of potential acquirers, both strategic and financial. The command file words it this way:

```
Load the `buyer-list` skill and build a universe of potential strategic and financial acquirers.
```